**Deleting `~/.claude/remote/`**

`~/.claude/remote/` is where Claude Desktop, by default, installs Claude Code and its `server` helper for each user that it logs in as on a remote machine for SSH sessions. Deleting this folder is the final step in removing those programs for one user on Linux or macOS. Do it after quitting Desktop and ending the Claude Code processes, the `server` processes and any programs left in the background. Claude Code's data in `~/.claude/` is removed in a separate step.